Subdomains count as allowed, and look-alike names don't, in the sample URL check for Claude's browser toolset (beta in the Python and TypeScript SDKs). The test `host == name or host.endswith(f".{name}")` accepts `docs.example.com` and rejects `badexample.com`. The scheme must also be `http` or `https`, apart from `about:blank` in any letter case. An address that makes Python's `urlsplit` raise `ValueError` is refused, and the TypeScript version relies on `URL.parse`. This is example code, not a production policy. Its two permitted names, `example.com` and `iana.org`, are stored in `ALLOWED_HOSTS`.